**Every new chat session begins with what looks like a cache miss, and Claude's cache diagnostics offers no reason for it. Should I be debugging this?**

No, that's the expected opening. A conversation's first Messages API turn opts in to cache diagnostics with a null ID:

```json
{ "diagnostics": { "previous_message_id": null } }
```

With no earlier message to compare against, the response's `diagnostics` field is always `null` on that turn. The token count has its own explanation: `usage.cache_read_input_tokens` is normally zero there because the prompt cache is being written, not read.

Neither value calls for troubleshooting. Save the response `id`, pass it as `previous_message_id` on the second turn, and start interpreting results from there.